**Capping Claude's spend in Slack channels**

Group and per-user limits on Claude Enterprise leave one kind of usage uncapped: work that Claude does in Slack channels. That work is charged to the organization's usage balance, with no individual seat paying for it. Controlling it requires the dedicated spend limit for Claude Tag (Claude in Slack, beta), found at claude.ai/admin-settings/usage/claude-tag, where limits per channel can optionally be added too. When someone messages Claude Tag directly in a DM, the cost goes to that person's seat instead.